While reviewing a pull request, a platform engineer notices that some calls carry opt-in flags and others carry none, and he suspects an oversight. The code manages and tests custom skills (uploaded instruction folders for Claude) with the Anthropic Python SDK, and the split matches the Claude Cookbook custom Skills tutorial (published October 15, 2025). Management calls under `client.skills`, such as create, list and delete, need no beta header, because the Skills API is generally available (GA) in SDK 2.x. The tutorial's `test_skill` helper, by contrast, passes three betas on its message request:

```python
client.skills.list(source="custom")  # no beta header

client.beta.messages.create(
    # ... model, container, tools, messages
    betas=[
        "code-execution-2025-08-25",
        "files-api-2025-04-14",
        "skills-2025-10-02",
    ],
)
```

He can approve the header-free management calls provided the project is on SDK 2.x.